**REVIEW.md and local `/code-review` runs**

`REVIEW.md` is a file that Claude Code's `/code-review` command follows during local reviews. Support for it arrived in Claude Code 2.1.333, released November 30, 2026. From that version, a local review took its direction from the `REVIEW.md` at the root of the repository, as that file stood on the repository's default branch. Running `claude --version` shows whether an installation is recent enough.